Four types of litigation event cannot be logged without an explicit answer about materiality: a substantive development such as new facts, a key document or a merits ruling; a strategy development such as a posture shift or a settlement offer made or received; a risk re-assessment in which severity or likelihood changed; and a regulatory or enforcement development. For each, Claude is told to prompt every time and to hold the user at that question until it is answered. This rule belongs to the `/matter-update` skill of the litigation-legal plugin, which Anthropic publishes in the anthropics/claude-for-legal repository on GitHub.